Context space is tight in the coding sessions of a Java developer who works on a marina's berth-booking chat. She has avoided large reference packs because she expects them to crowd out her own code with material for languages she never uses.

The `claude-api` skill, an Agent Skill bundled with Claude Code, covers eight languages and two surfaces, yet it doesn't load everything at once. It uses progressive disclosure, meaning that only the relevant documentation is read into context. Three things decide what is relevant:

* the project's language, detected from project files
* the surface, either the Messages API or Claude Managed Agents (beta)
* the task, such as tool use, streaming, or batches

When she asks for help streaming replies from the Messages API, the skill supplies Java material on streaming. Documentation for other languages and for Managed Agents stays out of context.